**Q: I'm reading the `comments` skill in claude-for-legal's regulatory-legal plugin and can't find the schema for comment-tracker.yaml. Where is it defined?**

It lives in the plugin's gap-surfacer reference skill. The `comments` skill, which tracks comment periods on proposed rules and logs filing decisions, points to gap-surfacer for three things:

- the semantics of the `comment-decision` `gap_type`
- the per-send Slack confirmation rule
- the comment-tracker.yaml schema

The `comments` skill also tells Claude to load gap-surfacer before doing substantive work. The tracker file that the schema describes is `~/.claude/plugins/config/claude-for-legal/regulatory-legal/comment-tracker.yaml`, which holds all tracked proposed rules and their status.